**Is there a less fiddly way to send a local file to Claude in Python than calling `open(..., "rb")` and typing out a MIME type every time?**

Hand the Files API a path and let the SDK do the reading:

```python
import anthropic
from pathlib import Path

client = anthropic.Anthropic()
uploaded = client.files.upload(file=Path("report.pdf"))
```

The `file` argument accepts a `pathlib.Path` or any other `PathLike` object, and the `anthropic` SDK reads it for you. This form is also async-safe with `AsyncAnthropic`, the asynchronous client. The Files API is out of beta, so no beta header is involved, but you need SDK 0.124.0 or later. Afterward, `uploaded.id` is the value to use as `file_id` in Messages API requests.